**I was told that if an MCP task needs input, the terminal is the only place to answer it. Is that still so?**

Not strictly. A terminal session is the recommended place in Claude Code for an MCP task (a long job run by the MCP server) that asks questions, but two cases let you answer elsewhere. In the VS Code extension, a form can open on Claude Code v2.1.346 or later. In a local desktop app session, a prompt can open if the task asks while Claude is still replying to your message. If you decline, or nothing opens, Claude Code asks the server to cancel the task unless an `Elicitation` hook accepts the request. A claude.ai connector's task in the desktop app uses a card instead.